**Q: Why won't chart 3 accept the `values.yaml` from our research preview MCP tunnel? We're replacing that tunnel after a compromise in Claude Enterprise.**

That is how the chart behaves: chart 3 of the MCP tunnel Helm chart refuses both the values and the images of chart 2, the chart that the research preview used. For a compromised tunnel whose banner said "This is a beta tunnel," you don't reuse the Helm values at all. Start the replacement from a new `values.yaml` and follow the Helm setup with new tokens and a new certificate authority (CA). Updating an existing values file with the new tunnel's ID and domain is an option only when the old tunnel didn't show that banner.